**Do I have to test every on/off permutation of my latency changes? With eight of them that's unaffordable.**

No full cross is needed. A measured latency search on a Claude API workload runs a short list of combinations, or sets of changes switched on together:

1. Every change off.
2. Every kept change that isn't a trade switched on. A kept change did its job when measured alone, and a trade is a kept change that costs quality or money.
3. The set from item 2 plus one extra at a time: each trade in turn, and each "can't tell" change still in play, meaning one whose result was within the noise but whose point estimate is favorable.

Changes that were sized from the logs aren't crossed into these combinations at all.